`claude --debug-file <path>` starts Claude Code and writes a log to the given path, which is the place to look when no OpenTelemetry data arrives at your backend. Failures from the exporters you configured appear as `[3P telemetry]` errors, with 3P standing for third-party. Lines that begin with `[Anthropic telemetry]` concern Anthropic's separate operational telemetry and don't indicate a problem with your setup.

```bash
claude --debug-file <path>
```